**How do I trim my `messages` list after a compaction without breaking the request? Python SDK.**

For the Claude Messages API's server-side compaction beta (`compact-2026-01-12`), which swaps older history for a summary, the Claude Cookbook uses this helper:

```python
def truncate_to_last_compaction(messages: list[dict]) -> list[dict]:
    for mi in range(len(messages) - 1, 0, -1):
        content = messages[mi].get("content")
        if not isinstance(content, list):
            continue
        for bi in range(len(content) - 1, -1, -1):
            blk = content[bi]
            if isinstance(blk, dict) and blk.get("type") == "compaction":
                trimmed = {**messages[mi], "content": content[bi:]}
                return [messages[0], trimmed, *messages[mi + 1 :]]
    return messages
```

It walks backwards through the messages and their content blocks until it meets the latest block whose `type` is `"compaction"`, then discards everything earlier. The exception is `messages[0]`, the original user prompt, which always stays so the request begins with a user turn. When no compaction block exists, the list comes back unchanged.